**How do I tell whether Claude Tag can reach our HubSpot from this Slack channel?**

Ask Claude in that channel:

```text
@Claude what can you access from this channel?
```

That prompt checks the channel's connections, which are the links to outside tools such as Google Drive, HubSpot or Snowflake that Claude can use there. If the connection you need is missing, an admin can add it to the channel. Run the check before pasting a prompt that relies on outside data. A question about leads needs a go-to-market connection such as HubSpot or Salesforce, and a metrics digest needs a data warehouse connection such as BigQuery or Snowflake.